Turning on Claude's codebase vulnerability scanning for an Enterprise organization takes someone who meets two conditions: they are an owner, and they hold a seat that includes Claude Code. That person goes to claude.ai/admin-settings/claude-security and switches on the beta capability. In the settings menu, the path to this page is Organization settings > Claude Security.